In Anthropic's commercial-legal plugin, vendor-agreement-review gives Claude three options to offer when a vendor's master services agreement (MSA) states no contract value. The preferred one is for the user to paste the Order Form value, which is then used for routing and in the memo. Second, the user can say whether the deal is above or below the escalation threshold, and the memo flags that routing was assumed without an annual contract value (ACV) in hand. Third, the review can route conservatively to the higher approver regardless.